A product manager at a software company is planning the next release of an app built on Claude. She wants to know whether her company's own customers can use Anthropic's top models in that app without their data being retained, and whether anything would still watch for abuse.

Anthropic addressed this on December 17, 2026. It announced that companies building products on Claude can offer their eligible customers zero data retention (ZDR) with Enterprise Frontier Safeguards (EFS), available that day in public beta. Those customers can get access to Anthropic's most capable models, like Claude Fable 5.2, inside the company's products. The access comes with two things together: ZDR, and automated safety monitoring to help detect sophisticated misuse. The offer is limited by eligibility, so the product manager's company and the customer both need to be eligible.